All the log says is `unknown_error`. That is what a developer at a craft-supply wholesaler finds when the restock-forecast agent misses its slot, though the agent's own model is still current.

A retired model elsewhere in the setup is one cause to check. In Claude Managed Agents (beta, header `managed-agents-2026-04-01`), a scheduled deployment starts sessions on a cron schedule. Its next scheduled trigger fails if a retired model is used by the deployment's agent version, by its advisor, or by an agent that it lists. The trigger records a run with `error.type: "unknown_error"` and pauses the deployment.

Claude Platform on AWS behaves differently. There the deployment stays active, and every scheduled trigger records a `session_creation_rejected_error` run until the agent is updated and the deployment is moved to the agent's latest version. A deployment that was paused also needs unpausing after those two steps.